**Sandbox release in Claude Tag**

The sandbox behind a Claude Tag session is released after a quiet period. Releasing it doesn't remove the conversation, which stays in the Slack thread where `@Claude` was tagged. A reply posted later continues the session. That ability has a limit: it lasts for as long as the session is kept.